**Wrote Claude Code settings for a new RBAC Group, but some members still get another group's settings**

A few people belong to two groups. I figured the most recently written settings would win. Why don't they?

**Answer:** Position decides this, and recency doesn't. The Claude Code Managed Settings API (beta, Claude Enterprise organizations only) keeps an ordering of groups named `rbac_group_order`. Settings written for a group that had none are placed last in that order. A member who is also in an earlier group continues to get the earlier group's settings until you move the new group up. Rewriting won't help either: when `POST /v1/organizations/claude_code/managed_settings/rbac_groups/{rbac_group_id}` replaces existing settings, the group stays in the position it already had.